Before the lifts open for the season, a ski resort's developer is tidying up the service that writes daily snow reports. It calls Claude Models on Google Cloud (Anthropic managed), the Claude API that Anthropic runs and that customers reach through a Google Cloud project. Three items remain on the list: a question about the resort's Google Cloud account, a teammate who lacks access, and a charge nobody recognizes.

None of the three is about Claude's output, and one team takes them all. For users of this offering, Google Cloud Support covers three areas:

- the Google Cloud account
- access
- billing

The developer can raise each item at https://cloud.google.com/support. This fits how the offering is arranged, since Google Cloud handles its access and billing. A question about models, API errors, or rate limits would go to Anthropic Support instead.